`messages`, the array passed to `client.messages.create` in the Claude TypeScript SDK, holds the whole conversation so far and not merely the newest line. The Claude API is stateless, so earlier `user` and `assistant` turns travel with each follow-up. A message thread is the exception: with one, the full history need not be resent every time.

```typescript
const response = await client.messages.create({
  model: "claude-opus-5-6",
  max_tokens: 16000,
  messages: [
    { role: "user", content: "My name is Alice." },
    { role: "assistant", content: "Hello Alice! Nice to meet you." },
    { role: "user", content: "What's my name?" },
  ],
});
```